**`proxy-injected` in AWS and Google Cloud variables**

`proxy-injected` is a placeholder value that can show up in a Claude Code cloud session. If an AWS or Google Cloud variable such as `AWS_ACCESS_KEY_ID` is set to `proxy-injected`, the session itself set it that way, and the value isn't a real credential. To give the session real credentials, add network secrets, which you store in the cloud environment's configuration.